**Getting Stage 3 behavior in a breakout**

Stage 3 of the guided demo in Anthropic's agent-sdk-workshop repository is the company-briefing agent with tools, subagents and memory enabled together. You don't need to edit anything to get a similar experience from a breakout-style agent. That all-on combination is what the `00-warmup` breakout ships with as its starting config, so a first run of the warmup should be recognizable to anyone who reached Stage 3.